While reviewing a wireframe that Claude made, a UX researcher named Jun keeps retyping his feedback into the chat by hand. Design and Slides in Claude Desktop on third-party (3P) let him comment on a design or deck instead, and send a comment to Claude with **Send to Claude** or `@claude`.

The comment goes to the chat or task that the design or deck was last open beside, or else to the one that made it. If neither is available, a comment sent from the design's or deck's own page starts a new task, unless the Claude tab is off.

When Jun works with the wireframe open beside a Code session, in Claude Desktop 20.3155.0 or later, the comment that he sends goes to that Code session.